Thousands of messages per hour and several million supported users are the scale figures that Anthropic's case study attributes to Coinbase's deployment of Claude. Alongside that capacity, the cryptocurrency exchange is reported to have seen significant improvements in search relevance for its AI-powered help center, reduced customer service handling time, and a higher automation rate for the chatbot that faces its customers.